**Q: I have a video ID from Zoom Events and nothing else. Which other IDs does the path need before I can fetch or edit that video's metadata?**

None. The Zoom Events API path for a specific video's metadata takes only the video ID, with no event ID or hub ID:

```
GET   /zoom_events/videos/{videoId}/metadata
PATCH /zoom_events/videos/{videoId}/metadata
```

GET retrieves the metadata under the operation ID `getVideoMetadata`, and PATCH updates it under `updateVideoMetadata`. That differs from the Video On-Demand (VOD) channel paths, which begin with `/zoom_events/hubs/{hubId}/vod_channels`. These two calls make up the whole Videos group in the Events reference of the Zoom plugin, a partner-built Claude plugin in Anthropic's knowledge-work-plugins repository. Both are relative to the base URL `https://api.zoom.us/v2`.